Sam, a developer who installed several Claude Code plugins, notices a chart in his VS Code chat panel and a message that looks altered, and wonders which parts came from Claude Code and which from an add-on.

The Claude Code VS Code extension answers that on screen. Whenever a mod (a plugin that draws its own interface or changes what Claude Code draws) contributes something, the panel puts a frame around it and labels it with the plugin's name. For a plugin named token-chart, the labels read "From the token-chart plugin" or "Edited by the token-chart plugin".

This applies both to things a mod draws and to things it rewrites, so Sam can read the label to find the plugin responsible. Mod drawings appear in the panel with extension version 2.1.299 or later, or 2.1.304 for sessions that don't fetch feature flags, such as Amazon Bedrock.